A wealth adviser has two client requests in one week: a comparison of machinery makers and a comparison of restaurant chains. The same columns will not serve both. For industrials, the comps-analysis skill in Anthropic's financial-services repository says to add backlog, order book trends and geographic mix, and to emphasize ROIC (return on invested capital), asset turnover and cyclical adjustments. For consumer companies, it says to add same-store sales, customer acquisition cost and brand value, and to emphasize revenue growth, gross margins and inventory turns. These are the skill's industry-specific modifications to a comparable company analysis. The adviser's machinery sheet therefore gains backlog and order columns, and the restaurant sheet gains same-store sales and customer acquisition cost.